"I interrupted it first, so why is the change still rejected?" A developer at a campsite-booking site wants to alter the agent in a session that is summarizing thousands of reviews, and `sessions.update()` keeps returning 400 with `workflow_run_open`.

In Claude Managed Agents (beta), an interrupt ends no dynamic workflow run (the agent's multi-thread job), so the error remains. Two routes close the runs before changing the session's `agent`, archiving the session or deleting it:

1. Send a `user.message` asking the agent to stop its runs.
2. Wait until every run has sent `workflow_run.status_ended`.

The second route has a catch: a paused run might not end by itself, so waiting on it alone is unreliable. For an archive or delete there is one more step, which is to send the request only once the session is `idle`.